# Questions from a new Owner: Claude Science on Team and Enterprise plans

*How do members get the life sciences connectors?*
A connector lets Claude use an outside service. When you, as an Owner, turn on **Claude Science: Life sciences**, Claude can connect PubMed, bioRxiv, Clinical Trials, and ChEMBL for members.

*A member who came from an individual plan remembers it differently. Why?*
On Pro, Max, and Ultra plans the person adds **Claude Science: Life sciences**, and Claude connects those four connectors if **Create and edit files** and **Use the internet while making files** are on.

*If I turn Life sciences off later, do the connectors disappear?*
No. Members keep access to connectors added with **Claude Science: Life sciences** after you turn off **Life sciences**, and also after you turn off Claude Science entirely. To take them away, remove them in **Organization settings > Connectors**.

*A member wants to save a personal API key for a site that a plugin uses. What is my part?*
Go to **Organization settings > Capabilities** and turn on the **API keys for plugins** toggle. If that site is waiting to be allowed, allow it there.

*What does the member do next?*
To save the key ahead of time, the member opens **Settings > Capabilities** and selects **Manage** next to **Credentials**. They then select **Add key** next to the site, paste the key, and finish with **Save key**. Claude uses that key for cloud code in the member's own unshared chats, and not for code on their own compute or in the new version of projects (beta).